Selecting **Custom** under **Provider** is how a Claude OpenTelemetry destination connects to an observability platform missing from the Claude Console's list. You then type the connection details yourself: the **OTLP endpoint URL**, the **Request headers**, and, if needed, the optional **Traces endpoint URL**. Picking a platform that the Console does list works differently. Those three fields give way to the details that the platform asks for, such as an API key.